# How to get a change to the Anthropic C# SDK ready for review

These steps follow the CLAUDE.md contributor guide in anthropics/anthropic-sdk-csharp. The entry-point scripts are `bootstrap`, `build`, `test`, `format` and `lint`, all under `./scripts/`.

1. **Follow the settings of the project you are in.** Everywhere in `src/`, warnings are errors and nullable reference types are on. Target frameworks, `LangVersion` and `ImplicitUsings` come from `src/Directory.Build.props`, but several projects override them.

2. **Build.** `./scripts/build` compiles both `Anthropic.sln` and `examples/Anthropic.Examples.sln`.

3. **Revert IDE churn before committing.** That covers `.sln` header rewrites, added `this.` qualifiers, editor-specific `.gitignore` entries and whitespace-only diffs.

4. **Format and lint before pushing** any change to C# or project files:

```bash
./scripts/format
./scripts/lint
```

   Formatting repairs line endings. `.editorconfig` sets CRLF for `.cs` files, and csharpier flags the LF files that occasionally arrive through code generation.

5. **Deal with lint findings.** Lint consists of `dotnet csharpier check .`, at a pinned version obtained through `dotnet tool restore`, together with `dotnet format style` and `dotnet format analyzers` at info severity. At that severity even IDE/CA suggestions cause a failure. Prefer fixing a finding to suppressing it, and add a comment to any suppression that is genuinely needed. CI is the source of truth, not a local run.

6. **Rebase onto the current default branch** before asking for review. A stale base shows up as dozens of unrelated "changed" files.

7. **Open the pull request against the default branch,** which is `main` on the public repository. Do not target or push to `next`. It belongs to release automation, and a commit that lands there outside the release flow breaks the sync.